**GKE got to 1.37.2-gke.1325000 before we finished moving our self-hosted Claude Managed Agents sandboxes off `v1alpha1`. Where do I even start?**

Begin by checking which Agent Sandbox API versions the cluster lists, because the output decides the fix:

```bash
kubectl api-versions | grep agents.x-k8s.io
```

When `v1alpha1` and `v1beta1` both show up, fix the stored versions, meaning the record of versions kept in each resource type's CRD status. That fix carries a risk of unreadable objects, so check its conditions first.

When only `v1beta1` shows up, handle each environment separately. Reinstall the sandbox Helm chart for any environment whose install still uses `v1alpha1`. The others need only their owner references updated from `agents.x-k8s.io/v1alpha1` to `agents.x-k8s.io/v1beta1`. Either way, verify the migration afterward.